**Letting your own app's users approve a flagged tool**

Tomás is building a support-desk application on the Agent SDK. One tool that it uses comes from a Model Context Protocol (MCP) server and gives a customer access to a shared folder. The server marks it with `_meta["anthropic/requiresUserInteraction"]: true`, which requires a person's explicit approval on every call. Tomás saw Claude Code deny this tool in non-interactive mode with `--permission-prompt-tool`, even after an `allow`, and he fears his app can never run it.

The Agent SDK's `canUseTool` callback is the route that works. It does receive calls to tools flagged with `anthropic/requiresUserInteraction`, and it can approve them. The callback gets this ability because an SDK application is expected to show these calls to a user. Tomás should present each request to the support agent at the screen and have `canUseTool` approve the call once that person agrees.